**Contents of a network event from a self-hosted Agent Proxy**

A network event is Anthropic's record of an outbound Claude Tag request. For a self-hosted Agent Proxy, Anthropic can keep one when it allows a request and for most requests it refuses. Every event holds:

* the host
* for a check on one request, the method and the path without its query string
* Anthropic's decision, and the reason for a refusal
* the rule and credential that applied, with the credential's name
* the time
* IDs for the session, its Slack threads, the members who posted there, and the Claude accounts that own and started the session

Headers are never included.